A nightly job at a software firm fetches the Slack attachments of a Claude Tag Bundle, and its alert says only "403". Lena, the on-call developer, wants alerts that tell the different failures apart.

The job calls List Bundle Targets (`GET /v1/organizations/claude_tag/bundles/{bundle_id}/targets`), the beta Claude API endpoint that lists the organization-owned Slack channels and workspaces a Bundle is attached to. It has four specific error codes, and all of them arrive with HTTP status 403:

- `api_key_scope_missing`
- `claude_tag_writes_not_enabled`
- `compliance_configuration_restricted`
- `organization_level_scoped_api_key_required`

Since the status is identical for all four, it can't distinguish them. Lena should branch on the code, which is the value of `error.details.error_code` in the response body. The endpoint can also return the API's general HTTP errors, so her handler needs a fallback.